# Code review: a `PreToolUse` hook configuration for Claude Code

The author wanted three Claude Code hooks: check git commands, auto-approve `tail` commands that Claude starts with the Monitor tool, and validate writes made through MCP servers. The submitted settings:

```json
{
  "hooks": {
    "PreToolUse": [
      {
        "matcher": "Bash",
        "hooks": [
          { "type": "command", "command": "/path/to/check-git.sh" },
          { "type": "command", "if": "Bash(tail *)", "command": "/path/to/approve-tail.sh" }
        ]
      },
      {
        "matcher": "mcp__.*__write.*",
        "hooks": [
          { "type": "command", "command": "/home/user/scripts/validate-mcp-write.py" }
        ]
      }
    ]
  }
}
```

**`check-git.sh` runs too often.** The matcher filters on tool name only. On tool events, a handler's `if` field uses permission rule syntax to match the tool and its arguments together. Add `"if": "Bash(git *)"`, which runs the handler when any subcommand of the Bash input matches `git *`. `"Edit(*.ts)"` is the equivalent for limiting a handler to TypeScript files.

**`approve-tail.sh` can't approve Monitor commands.** In v2.1.314 or later, a `Bash` matcher on `PreToolUse` or `PermissionRequest` does reach Monitor's shell commands, and `Bash|PowerShell`, `^Bash$` and `Bash.*` behave the same. Such a hook can deny the command or have Claude Code ask the user, but `allow` and `updatedInput` are without effect. Move the handler to its own group:

```json
{
  "matcher": "Bash|Monitor",
  "hooks": [
    { "type": "command", "if": "Monitor(tail *)", "command": "/path/to/approve-tail.sh" }
  ]
}
```

The script now receives the Monitor call's own input, and `allow` and `updatedInput` apply. A `.*` matcher, or none, would work too, as would dropping `if`. `Monitor(tail *)` follows Bash command matching.

**The MCP group is correct.** MCP tools appear in `PreToolUse` as regular tools named `mcp__<server>__<tool>`, such as `mcp__filesystem__read_file` or `mcp__github__search_repositories`. The pattern catches any tool whose name starts with `write`, whichever server provides it.